# Code review: a Java tool class for Claude

A pull request adds this class and registers it with `addTool(LookupOrder.class)` on the beta `MessageCreateParams` builder of the Anthropic Java SDK. The SDK generates the tool's JSON schema from the class.

```java
static class LookupOrder {
    String orderNumber;
    public int callCount;
}
```

**The name doesn't match the dispatcher.** The author's dispatch code compares `toolUseBlock.name()` with `find_order`. By default the SDK takes the class's simple name and converts it to snake case, which produces `lookup_order`. Either change the comparison or add `@JsonTypeName("find_order")` to set the name explicitly.

**`orderNumber` is meant to be a parameter but isn't `public`.** Marking it with `@JsonProperty` includes a non-`public` field in the schema. The same annotation works on a non-`public` getter method.

**`callCount` is bookkeeping.** It is `public`, yet it isn't an input to the tool. `@JsonIgnore` leaves a `public` field or getter out of the parameter schema.

**Nothing is described.** Use `@JsonClassDescription` to say when and how to use the tool, and `@JsonPropertyDescription` to explain each parameter.

The revised class applies all four comments:

```java
@JsonTypeName("find_order")
@JsonClassDescription("Look up an order when the user supplies its number")
static class LookupOrder {

    @JsonProperty
    @JsonPropertyDescription("The order number, e.g. A-1042")
    String orderNumber;

    @JsonIgnore
    public int callCount;
}
```